**Which Claude for M365 data includes the whole user agent string?**

A complete browser user agent string, naming the operating system and usually the browser with its version, leaves the device when Claude for M365 reports an error for a user signed in with a Claude account. Alongside it travel the account ID, the hosts contacted (a connector's host can be among them), and the add-in pages the user visited beforehand. The failure itself is described by its type, its location in the add-in's code, the tool that failed, and details like IDs and counts. All of this makes up the error report that the add-in sends to Sentry.